**Q: Any way to run Westlaw research from Claude for Legal?**

A: Yes, through the plugin listed as cocounsel-legal (Thomson Reuters) in Anthropic's Claude for Legal repository. It has a single command, which runs the deep-research skill:

```
/cocounsel-legal:deep-research
```

The command runs Westlaw Deep Research in three steps. It starts the research, polls it (checks back on its progress), and then presents a fully cited report. The repository's general caution is that every plugin output is a draft for attorney review, and a lawyer reviews, verifies and takes professional responsibility for anything that goes out.